**Planning to shut down our Linked billing app next quarter. I assume Anthropic sends our customers a notice when the app goes away?**

Anthropic doesn't email them, so the notice has to come from you, and it should go out before you delete anything. Linked billing is part of Claude Platform OAuth, which is in beta, and deleting an app there is permanent. Every customer is unlinked. Any request that tries to bill one of those customers is refused, all of the app's OAuth tokens are revoked, and its client ID no longer works. There is no way to undo the deletion, so schedule your announcement first and click **Delete app** in the Claude Console only after customers have heard from you.